A finance controller at an architecture firm wants to know how the company's ceilings on Claude spending are recorded, so that she can match each one to a line in her own budget sheet. In the Claude platform's organization API, each configured ceiling is a `SpendLimit` object. It is a cap on metered spend for one scope, meaning what the cap applies to, and one period, meaning the window over which it resets.

Two fields identify the object. The `type` field is always `spend_limit`, and the `id` field is a unique tagged ID of the form `spl_...`:

```json
{
  "type": "spend_limit",
  "id": "spl_..."
}
```

Since the `id` is unique, the controller can store it next to each budget line and use it to tell one configured limit from another.